# Code Review: Speeding Up a Claude Code Eval Workflow

This pull request tries to shorten a GitHub Actions job that runs Claude Code evals. Each eval is a JSON file with a prompt, checks, and a `from` commit to start at, and the suite exists to test changes to CLAUDE.md, skills, and hooks.

```diff
       - uses: actions/checkout@v4
-        with:
-          fetch-depth: 0
       - run: npm install -g @anthropic-ai/claude-code
...
             git worktree add -q --detach /tmp/run "$(jq -r '.from' $eval)"
-            rm -rf /tmp/run/evals /tmp/run/.claude
             cp -r CLAUDE.md .claude /tmp/run/
...
-              claude -p "$(jq -r '.prompt' $eval)" \
+              claude --bare -p "$(jq -r '.prompt' $eval)" \
                 --allowedTools "Read,Edit,Bash(make test)" \
                 --output-format json > /tmp/result.json
               /tmp/evals/check.sh "$eval" /tmp/result.json
```

**On `--bare`: please remove it.** The flag does make a non-interactive Claude Code run start faster, but it gets that speed by skipping CLAUDE.md, skills, and hooks. Those files are the thing this suite tests.

**On `fetch-depth: 0`: please restore it.** Every eval begins at an older commit, and the `git worktree add` line makes its scratch checkout from that commit.

**On the `rm -rf` line: please restore it.** Removing `evals/` stops a run from coming across its own checks in the repo. The old `.claude` is also cleared before the branch's CLAUDE.md and `.claude/` are copied in and committed, which puts the old code under the new configuration. Grading happens from `/tmp/evals`, a copy made with `cp -r evals /tmp/evals` before any run.

**Lines that can stay.** The `npm install -g @anthropic-ai/claude-code` step is correct, and so is the step's `ANTHROPIC_API_KEY: ${{ secrets.ANTHROPIC_API_KEY }}` environment entry. The `claude -p` call is fine without the new flag: it allows `Read`, `Edit`, and `Bash(make test)`, writes JSON to `/tmp/result.json`, and `check.sh` grades that run so failures can be counted.